**Briefing for engineering leaders and maintainers: distributing Claude Code plugins**

*Subject.* Claude Code plugins, which Anthropic released in public beta on October 9, 2025, are installable bundles of slash commands, agents, MCP (Model Context Protocol) servers, and hooks. Anthropic presents them as a way to standardize Claude Code environments around shared best practices.

*Relevance to team leads.* Hooks customize Claude Code's behavior at key points in its workflow. Among the use cases Anthropic lists is enforcing standards, in which an engineering leader keeps a team consistent by using plugins to make sure particular hooks run for code reviews or testing workflows.

*Relevance to maintainers.* Another listed case is supporting users. An open source maintainer, for example, can ship slash commands (custom shortcuts) that help developers use the maintainer's packages correctly.

*Distribution.* Plugins can be shared through marketplaces, which are curated collections where other developers find and install them. Creating one is open to anyone. An organization can use a marketplace to distribute approved plugins internally, and marketplaces also serve to share plugins with the community and to build on existing solutions for common development challenges.

*Hosting requirement.* A marketplace needs only a git repository, a GitHub repository, or a URL, together with a properly formatted file at `.claude-plugin/marketplace.json`.

*Day-to-day use.* Plugins are designed to be switched on and off. Developers enable a plugin when they need its capabilities and disable it otherwise, with the aim of reducing system prompt context and complexity.